"I couldn't load that page," reports a birdwatching app's agent whenever a user pastes a link to a regional sightings blog. Links to the app's main species database open normally.

This is how `web_fetch`, the page-reading tool in Claude Managed Agents, behaves when the environment uses `limited` (deny-by-default) networking. The URL's host is compared with the environment's `allowed_hosts`. If no entry matches, the agent gets an error result in place of the page content. The check applies even though `web_fetch` runs on Anthropic's servers.

The fix is to add the blog's host:

```json
{
  "networking": {
    "type": "limited",
    "allowed_hosts": ["species.example.com", "blog.example.com"]
  }
}
```

The same site belongs in the tool's `allowed_domains`, on its `configs` entry in the agent toolset. Hosts listed in `allowed_hosts` are open to the sandbox too.